Mei, a product manager prototyping a volunteer sign-up tool for a food bank, types "make a sign-up form" and keeps getting results that miss what she had in mind.

Her gap is Description, one of the four competencies in the 4D Framework for AI Fluency, taught in Claude Academy's AI Fluency for Builders course. Description means communicating clearly what you need and how you want AI to approach it. For builders, it is about conveying requirements and intent clearly.

Both halves of that definition apply to Mei's request. She states the need: volunteers choose one shift, and each shift holds six people. She also states the approach: start with a plain layout and leave styling for later. Description pairs with Discernment, the evaluation of AI's output, in the inner loop that guides daily AI interactions.